**Why is the Compliance API toggle locked on?**

*Org admin here. Claude Console, Enterprise Frontier Safeguards. Compliance API toggle won't turn off. Bug?*

That's intended behavior. A Claude Console organization with Enterprise Frontier Safeguards can't turn off Anthropic's Compliance API itself, because two features need it: Safety Cases and Access Transparency.

For a Console organization linked to a Claude Enterprise parent organization, the Compliance API turns on when the organization accepts the EFS and Enterprise Data Controls terms. The **Compliance API** toggle on the Compliance page in the Claude Console then shows as locked on. Having the parent disable its own Compliance API won't change this, since the API stays on for the linked organization. Take the request to your Anthropic account team or to Anthropic support at support.claude.com.